`init_skill.py` is the script at the center of Step 3, "Initializing the Skill," in the skill-creator guide of Anthropic's plugin-dev plugin. The guide says to always run it when creating a new Claude skill from scratch. It takes the skill's name and an output path:

```bash
scripts/init_skill.py <skill-name> --path <output-directory>
```

Step 3 is skipped only if the skill being developed already exists and needs iteration or packaging, in which case work continues with the next step.